A file read inside the working directories succeeds in a Claude Agent SDK session that denies prompts, because such a read needs no approval in `default` mode either. Most calls covered by an allow rule or approved by a `PreToolUse` hook succeed as well. The hook's `allow` has limits, since it can't clear an `always_ask` tool call, a file-reading tool's access to a network path, or a recognized critical-path removal such as `rm -rf ~`. Recognition of those removals is imperfect and can miss some commands. This is how the `dontAsk` permission mode behaves.